A go-to person who is not the manager makes a huge difference to someone joining a team, according to one of the tips in Anthropic's HR plugin. For that reason the tip advises giving every new hire an onboarding buddy. The recommendation is the third and last tip of the `/onboarding` skill, found in the `human-resources` plugin of the anthropics/knowledge-work-plugins repository on GitHub.